**I want my agent's web access limited to our vendor's docs site. Since we self-host the Managed Agents sandbox, do I just write a firewall allowlist?**

A firewall allowlist handles only part of it. Your VPC or firewall rules decide what the sandbox itself can reach, for example from bash or code running in your container. They have no effect on `web_search` and `web_fetch`, because both tools run on Anthropic's servers in `self_hosted` and `cloud` environments alike.

Restrict those two in the agent toolset instead. Set `allowed_domains` or `blocked_domains` on each tool, or turn the tool off. For your case, keep the firewall rule for the container and also list the vendor's domain in `allowed_domains` on `web_search` and on `web_fetch`.